**Claude Code and the Microsoft 365 add-in under the Enterprise Admin Console: a comparison of limits**

On November 20, 2026, Anthropic's changelog reported that admins who manage Claude Desktop from the Enterprise Admin Console can also manage Claude Code and Claude for Excel, PowerPoint, Word, and Outlook there, in beta. The coding tool and the Office add-in (Claude for Microsoft 365) come with different limits.

| | Claude Code | Claude for Microsoft 365 add-in |
|---|---|---|
| Who is affected | Developers who are signed in to the organization | Members who sign in to the organization |
| What is unavailable | Remote Control, cloud sessions, voice mode, and connectors from the developer's claude.ai account, while signed in | Bedrock Mantle and custom Bedrock base URLs |

With Claude Code, the restriction falls on features. The four items in the table aren't available for as long as the developer is signed in to the organization.

With the add-in, the main restriction is reach. Admins manage the add-in's settings in the console, yet those settings apply only to members signed in to that organization. A member is able to change the add-in's connection or log in with another paid account. If that account is on a personal plan, for example, the member's prompts and document content go to Anthropic. Separately, the add-in doesn't support Bedrock Mantle or a custom Bedrock base URL.